**0.x beside 1.x: runtime behaviour that changed in the `anthropic` Python SDK**

Most of the move from `anthropic` 0.x to 1.x consists of renames and removed arguments. The behaviours compared here change while the calling code looks the same. Three concern the Amazon Bedrock clients, `AnthropicBedrock` and `AsyncAnthropicBedrock`, and one concerns custom HTTP headers.

| Situation | 0.x | 1.x |
|---|---|---|
| Bedrock client built with no region configured | Warned and used `us-east-1` | Raises `ValueError` at construction |
| Region set only in the AWS profile | Profile not honoured for region lookup | Profile honoured, as the last source |
| Bedrock stream event of a type the SDK does not know | Yielded | Skipped |
| One header name supplied in two casings | Code could rely on both lines being sent | The later entry replaces the earlier one |

The first two rows interact. A 1.x client turns to the boto3 session / `aws_profile` region only after finding neither an `aws_region=` argument nor `AWS_REGION` / `AWS_DEFAULT_REGION`. When that final lookup is also empty, the error appears as the client object is created, before any request is made.

The third row has a single known instance, the `amazon-bedrock-invocationMetrics` frame. A loop that iterates over a Bedrock stream on 1.x never receives it.

The fourth row covers all four places where custom headers can be supplied: `default_headers`, `extra_headers`, `with_options(default_headers=...)` and the `ANTHROPIC_CUSTOM_HEADERS` variable. Names such as `X-Job` and `x-job` identify one header across them, so only the later value is sent.